**Q: My app starts a conversation on Claude Fable 5.1 and sometimes hands it to an older model. I send the full history back each time. Does the older model see the earlier thinking?**

It doesn't. Thinking blocks produced by Claude Fable 5.1 and Claude Mythos 5.1 are preserved across turns only for the model that produced them or for a newer one. When you replay such a block to an earlier model, the API drops it.

To see when that happens, send the `thinking-binding-controls-2026-08-01` beta header. The response then includes an `input_transformations` field that reports the dropped blocks.